A site investigator has seen participants in earlier studies quietly start skipping doses, and he wants the new trial's protocol to say what staff should do when that happens. Anthropic's clinical-trial-protocol skill (GitHub repository anthropics/healthcare) builds this into protocol Section 6.5, Study Intervention Compliance.

Routine documentation comes first. Compliance is recorded at each visit, the reasons for any non-compliance are documented, and compliance is reviewed with the participant at visits.

When a participant is non-compliant, the skill lays out a response. The investigator discusses the matter with the participant, assesses the barriers to compliance, and provides education and support. If non-compliance is persistent, study discontinuation is considered per Section 7 of the protocol, which covers discontinuation and withdrawal. The wording is "consider", so a missed dose leads to a conversation and support, and discontinuation comes up for persistent cases.